**Who does what: roles across two organizations in Linked billing**

Two separate Claude organizations appear in every Linked billing integration, and the word "Admin" applies to both. Linked billing, part of the Claude Platform OAuth beta, lets a customer's organization pay for Claude usage inside a developer's product. The table sorts the people involved.

| Person | Organization | Role needed | Job |
|---|---|---|---|
| App creator | Developer's | Admin | Creates the OAuth app in the Claude Console |
| Approver | Customer's | Admin or Billing | Approves the app on Claude's approval page |
| Test customer's approver | Test customer's | Admin or Billing, and added as a test user | Links the app before it is live |

**The app creator.** The OAuth app registers the product with Anthropic, and it is where the product's client ID comes from. Creating it falls to an Admin in the developer's own organization.

**The approver.** This person works for the customer. On `auth.claude.com`, they see the app's name, its logo, and what it asks for, and they decide on that basis. Someone who holds neither the Admin nor the Billing role can't approve. The customer's organization has its own condition to meet: it must pay Anthropic directly.

**The test customer's approver.** Until the app is live, linking is limited to its test users. A developer therefore adds this person as a test user first, links and bills the test customer next, and tests and publishes the app after that.

Because the service is a prerelease Beta Service, its behavior can change, and it might not be suitable for production use.